Tomasz got a new laptop and wants to spend the weekend writing a Kotlin chatbot that lets Claude use tools from other programs. He is unsure what to install before starting.

The Kotlin version of the Model Context Protocol (MCP) "Build an MCP client" tutorial covers this goal: it builds an LLM-powered chatbot client that connects to MCP servers. Its requirements are JDK 17 or higher and an Anthropic API key for Claude. Tomasz also needs both `java` and `gradle` installed, and Java can be downloaded from the official Oracle JDK website. To verify the Java installation, he runs:

```bash
java --version
```

If the output shows a version below 17, he needs a newer JDK before going on. The finished client uses MCP protocol version 2025-11-25, so it will not connect to servers that accept only 2026-07-28.